Python 3.11 or newer, Anthropic Python SDK >= 0.72 and an Anthropic API key make up the required environment for one Claude Cookbook guide, whose examples run on the model `claude-sonnet-4-6`. Readers are also expected to know Python fundamentals (async/await, functions, basic data structures) and the basics of agentic patterns and tool calling. That guide is the Programmatic Tool Calling (PTC) tutorial from November 24, 2025, which teaches how Claude can call tools from code it writes.